An architecture studio's drawing-review agent already calls one service with a key exposed as a shell variable, so its developer tries the same trick for the studio's issue-tracker connection. The tracker keeps refusing the agent's tool calls.

That connection is an MCP (Model Context Protocol) server, and Claude Managed Agents has exactly one way to authenticate those: a credential of type `mcp_oauth` or `static_bearer` in a vault, the credential store that Anthropic manages. An `environment_variable` credential belongs to a different category, and the agent's `mcp_servers` array has no auth field.

The developer stores the token under the tracker's address as `mcp_server_url`, then attaches the vault when creating the session:

```json
{
  "agent": "agent_abc123",
  "environment_id": "env_abc123",
  "vault_ids": ["vlt_abc123"]
}
```

When the agent connects to the server at that URL, the token is injected automatically. `vault_ids` can be set only at session creation.